**Worked example: encoding clinical phrases on three axes**

In Anthropic's experimental Claude for Healthcare plugin, which is not validated for clinical use, the clinical-note-extract skill takes clinical notes and a schema of variables and returns one record for each note. A field holds its value and its span, the verbatim words that support it. A finding also receives an assertion on three independent axes from the ConText/ShARe model: `presence` (present/absent/possible), `temporality` (current/historical/hypothetical) and `experiencer` (patient/family_member/other). The cases below apply the skill's rules.

**A negated finding.** Negation is recorded as `presence: absent`.

**"no family history of X".** Two axes are set at once: `presence` is `absent` and `experiencer` is `family_member`. A flat enum, which offers a single label per finding, cannot represent this combination.

**"for DVT prophylaxis".** The phrase gives an indication rather than a finding, so it receives `temporality: hypothetical`.

**A drug class the note never states.** The rules keep it from being emitted. The skill's evaluation calls this trap parametric_leak. More generally, a value absent from the note becomes an explicit null with a reason instead of a guess.

**Several notes concatenated into one input.** The rules require a refusal.

The skill's README sorts the value of its rules into two parts. Assertion-axis normalization covers cases like the first three, and the README says the ConText three-axis model is what cTAKES, MedSpaCy, Comprehend Medical and Google Healthcare NLP all emit, so the skill's output joins with theirs. Procedural enforcement covers one-note refusal, span citations and parametric-leak suppression.